A new participant's arrival is too early to subscribe to their video in the Zoom Video SDK for Windows. The Zoom plugin's Windows Video SDK guide tells developers not to subscribe inside `onUserJoin` and to wait until video is ready. The later callback receives a user list, which the app walks with `GetCount()` and `GetItem(i)`. For each user whose `user->GetVideoPipe()->getVideoStatus().isOn` is true, it calls `user->GetVideoCanvas()->subscribeWithView(hwnd, aspect, resolution)`. That callback is `onUserVideoStatusChanged`.